While tidying the configuration of a school's timetable agent, a developer wants to shorten the list of per-tool settings. One entry turns a tool off, and she assumes that omitting it from her next request will leave it stored and unchanged.

That assumption fails with Claude Managed Agents on Amazon Bedrock (beta). When a toolset is sent, any `configs` entry left out is dropped. Its tool then follows the toolset's settings, and those include whether the tool is enabled as well as its permission policy, the rule for whether a call waits for approval.

She can use this deliberately: omitting an entry is how a tool returns to the toolset's `default_config`. For the tool that must stay off, she sends its entry again along with the toolset, since without it the tool can become enabled.